Three regional dealers license the same tractor parts lookup tool, in which a mechanic photographs a broken component and asks what to order. One dealer's instance calls the Claude API directly, a second uses Claude Platform on AWS, and the third uses Claude Models on Google Cloud (Anthropic managed). The vendor's developer has begun a spreadsheet to track which instance can handle photos in single requests and which can handle them in agent sessions.

For these three platforms every cell holds the same answer. Vision (sending images to Claude) is available on all models, through the Messages API and through Claude Managed Agents alike. The one-shot lookup and the agent-based ordering flow can both accept photos at all three dealers. The Google entry needs care: Claude Models on Google Cloud (Google managed) is a separate platform, where vision is listed for the Messages API with base64 sources only.